# Welcome note to a new iOS developer on a team that uses Claude

Hi, and welcome. Our note-taking app talks to two models through Apple's Foundation Models framework, and here is what you need for your first week.

Short jobs, like suggesting a title, go to Apple's on-device model. It is fast, private and works offline, but it is sized for lightweight tasks. Jobs that need larger context, frontier reasoning, or server-side web search or code execution go to Claude through Claude for Foundation Models, a beta Swift package that targets the OS 27 betas. Both run in a `LanguageModelSession`, so moving a feature from one to the other means changing the `model:` argument.

Claude needs a credential, set with `auth:`, and there are three kinds. `.apiKey` is for development and must never reach a release, because anyone could extract the key. `.proxied` sends requests through a back end that you run yourself. We have no back end, so we ship with `.appAttest`, which needs neither an embedded key nor a proxy:

```swift
ClaudeLanguageModel(name: .sonnet5, auth: .appAttest(clientID: "clid_..."))
```

Two limits come with that line. Requests have to go to the Claude API at `api.anthropic.com`, and the app has to be on a physical device with a Secure Enclave.

You will notice the second limit on day one, because the Simulator can't perform App Attest. While you iterate there, use a Developer API key scoped to one workspace:

```swift
ClaudeLanguageModel(
  name: .sonnet5,
  auth: .apiKey(ProcessInfo.processInfo.environment["ANTHROPIC_API_KEY"] ?? "")
)
```

Go back to `.appAttest` whenever you run on real hardware.